After deciding how freely members of a Claude Enterprise organization may create and share skills and plugins, whether code execution stays on, how far projects can be shared, and what always-on guidance Claude receives through organization instructions, the next step is to apply those choices. All four sets of controls are found in the same place, Organization settings.